**`display_name` in Create a Vault**

`display_name` is the required body parameter of `POST /v1/vaults`, the Create a Vault endpoint in the Claude API's Managed Agents beta. It is a string that gives the vault, a store of credentials for agents during sessions, a human-readable name. The length has a minimum of 1 character and a maximum of 255 characters. The same field appears in the returned `BetaManagedAgentsVault` object.

```json
{
  "display_name": "Example vault"
}
```